**Plans that include Claude Code cloud sessions**

Claude Code cloud sessions, the Claude Code sessions that run on Anthropic-managed cloud infrastructure, are available on the Pro, Max, and Team plans. Enterprise access carries a condition tied to seat type: Anthropic's changelog entry on general availability says cloud sessions are available to Enterprise users who have premium seats or Chat + Claude Code seats.